**Q: I've always just grabbed the first item of `content` from a Claude API response to get the reply. Is there a reason Anthropic's support chatbot example doesn't?**

The `content` list holds blocks of different types, such as `text` and `tool_use` (a request to run one of your tools). The Python example selects by type instead of by position, taking the first block whose type is `text`:

```python
text_block = next(
    (block for block in response_message.content if block.type == "text"), None
)
if text_block is not None:
    response_text = text_block.text
```

The `None` default covers a response with no text block. In that case the chatbot runs `raise Exception("An error occurred: Unexpected response type")`. It applies the same approach to the follow-up response that comes after a tool result: find the first `text` block, and raise that exception when there isn't one.